**Test connection gave me `Vertex auth cannot be probed from the main process.` Did I break my credentials?**

That message says nothing about whether your credentials work. It comes from earlier releases of Claude Desktop on 3P, where **Test connection** with the **Vertex AI** provider (Google Cloud's Agent Platform) sends no test request at all, whichever **Credential kind** you selected, and returns exactly that text.

Later releases do send a short test request, though only for **Cloud vendor profile**, the service-account key option. To check the connection with any credential kind, click **Apply Changes**, then **Save & Restart**, complete **Sign in with Google Cloud** if you use **Interactive sign-in** or **Workforce Identity**, and send a message. A reply from Claude means the connection works.